The weather routine is an optional status routine in Anthropic's oncall-kit, which deliberately has no polling status service. It places a deterministic cadence guard, a check on whether a firing should do anything, in front of a compose step that is gated on events. The schedule fires often, but most firings exit early after two reads, post nothing and cost a few hundred tokens. Only *events* reach the channel, and the report page absorbs everything else.